**Did Anthropic really recommend a 24-hour patch window for internet-facing apps?**

It did, with a specific trigger. In "Preparing your security program for AI-accelerated offense," Anthropic recommends patching internet-facing applications within 24 hours of an exploit becoming available. For other vulnerabilities, the recommendation is to patch within days. The advice appears under the goal of reducing time-to-patch on internet-exposed systems. Anthropic's broader reasoning is that AI models excel at reversing a patch into a working exploit, which shortens the window between a patch being published and an exploit becoming available.